For every regime that applies to an AI system, the `aia-generation` skill in Anthropic's claude-for-legal repository has Claude research that regime's own tier taxonomy, for example prohibited / high-risk / limited / minimal, or its equivalent. Claude finds the criteria for each tier and cites primary sources with pinpoint references. It then places the system in a tier according to its function, affected parties and decision consequentiality. Any possible match with a prohibited practice is treated as critical and flagged immediately.